To split a day's Claude API costs by Workspace, by cost description, or by both together, a caller of the legacy `GET /v1/organizations/cost_report` endpoint adds grouping to the request. Code that reads such a response should expect several entries in a bucket's `results` array. The grouping is set through `group_by[]`, whose allowed values are `"workspace_id"` and `"description"`, in any combination. A breakdown by Workspace alone looks like this:

```bash
curl -G https://api.anthropic.com/v1/organizations/cost_report \
    -H 'anthropic-version: 2026-10-21' \
    -H "Authorization: Bearer $ANTHROPIC_API_KEY" \
    -d 'starting_at=2025-08-01T00:00:00Z' \
    -d 'group_by[]=workspace_id'
```